**I pasted some text into Claude Code and it suddenly treated it as a shell command. Why, and how do I get out?**

Your pasted text most likely began with `!`. In Claude Code, the `!` prefix enters shell mode, where input runs directly as a shell command without going through Claude. Pasting text that starts with `!` into an empty prompt switches to shell mode automatically, matching what happens when you type the `!` yourself. Pasting `! npm test` into a blank prompt, for example, sets it up as a shell command.

To leave shell mode, press `Escape`, `Backspace`, or `Ctrl+U` on an empty prompt.